**Async tools: who may write to the approval store**

Async tools on the Claude Messages API let Claude go on working while a slow call runs, so an application consults its own records before it allows a risky call such as a deploy, refund or payment. Those records have two legitimate writers: the approver and the system that performs the check. Content that Claude sends is not a valid input to them, and neither is text that a tool passes along from somewhere else.